**Add connectors and Browse connectors in Claude Desktop**

**Add connectors** is the menu entry that opens the connector directory in the Claude Desktop Code tab. Connectors are MCP servers with a graphical setup flow. In a local or SSH session with a Claude account, click **+** next to the prompt box, before or during the session, and select **Add connectors**. If the menu shows **Connectors** instead, select it and then **Browse connectors**. When neither entry appears, click **Plugins** in the sidebar, where the directory lists connectors and plugins together.